**Got a Claude Tag API error code I've never seen listed anywhere. Also, what's a "place" in these messages? Sorry, newbie here.**

Handle an unlisted code by its HTTP status. On a `429`, for example, wait the number of seconds in the `retry-after` header and then resend. The code, when present, arrives in `error.details.error_code`.

"Place" means a channel or workspace, as in this message:

```text
settings.environment_id: this place runs on a restricted runner pool, which an organization owner changes in claude.ai
```

Braces in a documented message mark a part that varies, so the setting and the reason in `settings.{setting}: {reason}` differ between responses. These conventions apply to the Claude Tag API beta, available to Claude Enterprise organizations only.